**Waiting versions and when they touch `updated_at`**

A waiting version in the Claude Enterprise Plugins API is a plugin version that has been stored but has not yet become the served one. It moves the plugin's `updated_at` at the point when it becomes the served version. Storing it does not necessarily move that timestamp. A recurring job that wants to notice a waiting version should save each plugin's `latest_version_id` (the newest version's ID) and compare it with the saved value on the following run.